"Do I have to squeeze all this into one file?" asks a developer on a scholarship-application portal. She has main instructions for handling PDFs, a guide to filling forms, a long library reference and a Python helper, and she wants `claude-sonnet-5-5` to be able to use all four.

She doesn't have to merge them. An Agent Skill on Claude Platform is a directory, and it can bundle extra materials beside its required entry point of instructions, `SKILL.md`:

```
pdf-processing/
  SKILL.md        (main instructions)
  FORMS.md        (form-filling guide)
  REFERENCE.md    (detailed API reference)
  scripts/
    fill_form.py  (utility script)
```

The files other than `SKILL.md` are Level 3 content, which is loaded as needed. Claude accesses them only when they are referenced, so her `SKILL.md` should point to `FORMS.md`, `REFERENCE.md` and `scripts/fill_form.py` where each one applies.